Whether a new system instruction can be appended partway through a Claude conversation rarely depends on the cloud chosen. It is stable on Microsoft Foundry, Claude Platform on AWS, the Claude API, Amazon Bedrock, Claude Models on Google Cloud (Anthropic managed) and Claude Models on Google Cloud (Google managed), given a supported model. The one platform caveat for these mid-conversation system messages concerns Amazon Bedrock's `bedrock-runtime`, where Converse does not support them and the call to use is InvokeModel.